A user should get the chance to look at a server's request for LLM output, and to approve it or not, before any sampling starts. In the Model Context Protocol (MCP), this human-in-the-loop step falls to the client, which should tell the user first. The request in question is `sampling/createMessage` (type `CreateMessageRequest`), sent from an MCP server to the client. It is defined in specification version 2026-07-28, where it is also marked deprecated (SEP-2577).